**Sixty-five hosts, a repeated host, or two lists at once**

A list of 65 hosts is one too many for a web tool in Claude Managed Agents, where the `managed-agents-2026-04-01` beta header applies. The ceiling is 64 and the floor is one. A hostname longer than 255 characters, an empty string and a host listed twice all break the rules as well. So does a single `web_search` or `web_fetch` config entry that carries an allow list and a block list together, which returns `Only one of allowed_domains or blocked_domains may be set.` These constraints hold equally for `allowed_domains` and for `blocked_domains`.